**Keeping MCP client credentials away from the wrong authorization server**

An MCP (Model Context Protocol) server might advertise an authorization server other than the one that provisioned a client's credentials. A client using the OAuth client credentials flow can refuse to send its credentials there by pinning the issuer it trusts, for example `https://auth.example.com`. In the official Python SDK, `ClientCredentialsOAuthProvider` and `PrivateKeyJWTOAuthProvider` take this value as `issuer="https://auth.example.com"`. The official TypeScript SDK's `ClientCredentialsProvider` and `PrivateKeyJwtProvider` take it as `expectedIssuer: "https://auth.example.com"`.